Among the Claude marketplace plugins that bear the "Anthropic verified" mark is one for producing documents and reports as PDFs, in desktop and mobile forms. That plugin is called FeatPaper. The "Made by" line on its claude.com page credits FeatPaper, which is also the name of the place where the plugin registers the documents.